**When is it safe to clean up an uploaded file?**

A blueprint-review app for architects deletes each uploaded file right after the first question about it. The developer assumes that the server-held conversation now has its own copy.

It doesn't. With message threads (Messages API beta, `thread` parameter, header `message-threads-2026-08-12`), files are held by reference. Every file the conversation uses must stay available for as long as the thread is in use, so the cleanup job should wait until the app is done with the thread.

A thread holds three things. The first is the conversation that the API sends to the model. The second is the `system` and `tools` values from the create request, the first request, which sets `"thread": {"type": "create"}`. The third is a fingerprint of the fixed fields, which the API uses to check later requests.